**How to run a first desktop agent with the Python SDK's computer toolset on the Claude API**

1. *Build on the Messages API.* The browser and computer use SDK toolsets, which are classes in the Python and TypeScript SDKs, are beta features offered on select models, and the Messages API is the API that carries them. Managed Agents doesn't offer them, so plan for code that calls Messages.

2. *Know what Claude is given.* The computer toolset runs the computer use tool, a set of 17 tools through which Claude receives screenshots of a desktop and works the mouse and keyboard. The desktop, and the driver that operates it, come from you rather than from the SDK.

3. *Pick a listed model.* On the Claude API the beta covers Claude Fable 5.2, Claude Mythos 5.2, Claude Fable 5.1, Claude Mythos 5.1, Claude Fable 5, Claude Mythos 5, Claude Opus 5.6, Claude Opus 5.5, Claude Opus 5, Claude Opus 4.8, Claude Sonnet 5.6, Claude Sonnet 5.5, Claude Sonnet 5 and Claude Haiku 5.5.

4. *Hand the toolset to the tool runner,* the SDK helper that runs the agentic loop. In this snippet `client` is your SDK client, `MyDesktop` stands for your own computer toolset class, `display` is the desktop it drives, and `confirm` is your callable that approves or refuses each call.

```python
with MyDesktop(display, confirm=confirm) as desktop:
    runner = client.beta.messages.tool_runner(
        model="claude-opus-5-6",
        max_tokens=1024,
        tools=[desktop],
        messages=[
            {"role": "user", "content": "Type today's agenda into the open text editor."}
        ],
        stream=True,
    )
    for stream in runner:
        print(stream.get_final_message())
```

5. *Recheck before moving.* The 14-model list in step 3 belongs to the Claude API. Some other platforms list fewer models, and Claude Opus 5.6, the model in the snippet, isn't on all of their lists.